`anthropics/anthropic` is the Terraform Registry source address of Anthropic's Terraform provider, which launched in beta on December 3, 2026. The provider lets developers manage Claude Platform resources as code. On the organization side, it handles resources such as workspaces, service accounts, Workload Identity Federation issuers, and federation rules. For Claude Managed Agents, it handles resources such as agents, environments, vaults, and skills.

```text
anthropics/anthropic
```